`high` is the value to start from when code switches to Claude Opus 5 and you need to decide on effort. It is that model's default for the `output_config.effort` parameter. Suggested starting points vary by target model, and proposing one is the job of effort calibration in `/claude-api migrate`, the subcommand of the `claude-api` Agent Skill that updates a codebase for a newer Claude model.